No paid subscription is needed to hold a spoken conversation with Claude, because every plan includes voice mode. What a paid plan adds to it is access to more capable models and to tool connections. As for devices, iOS and Android phones are the ones voice mode was primarily designed for, though people can also use it in the Claude desktop app and on the web.